Upstream IP validation in an MCP tunnel deployment (Claude Platform research preview) can call for an extra Helm value when `gateway.config.routes` target in-cluster Kubernetes Services. Some managed distributions allocate the Service CIDR outside the standard private ranges, so add `gateway.config.upstream.allowed_ips` to `values.yaml` for such routes. This holds with or without programmatic access. The sample MCP server is an in-cluster Service, and its route is:

```yaml
gateway:
  config:
    routes:
      echo: http://hello-mcp:9000
```